**We're down to a single host for our Claude Enterprise MCP tunnel and want it gone. Same steps as when we dropped the second host?**

No. An MCP tunnel can run on several clusters or hosts, each with its own install of the tunnel stack, and the procedure for removing one cluster or host applies while another install stays. It takes out that single install and leaves both the tunnel and its connectors in place. That was the right procedure when you went from two hosts to one. The host you have left is the last install, and for the last install you follow the separate procedure for removing the tunnel itself. Count the installs before you begin: with at least one staying behind, remove the install; with none staying, remove the tunnel.